**Q: What fields does a tool definition have in the Claude Cookbook's Programmatic Tool Calling example?**

Four. In the Claude Cookbook PTC tutorial (November 24, 2025, Python), every tool passed to the Messages API has a `name`, a `description`, an `input_schema` and an `input_examples` list. The schema is an object schema with `"type": "object"`, `properties` and a `required` list. Here is one tool, with its description cut to the first sentence:

```python
{
    "name": "get_custom_budget",
    "description": "Get the custom quarterly travel budget for a specific employee.",
    "input_schema": {
        "type": "object",
        "properties": {
            "user_id": {
                "type": "string",
                "description": "The unique employee identifier",
            }
        },
        "required": ["user_id"],
    },
    "input_examples": [
        {"user_id": "ENG001"},
        {"user_id": "SAL002"},
        {"user_id": "MKT001"},
    ],
}
```

The tutorial's baseline request passes its tools to `client.beta.messages.create` with `betas=["advanced-tool-use-2025-11-20"]`.